Legal holds and flagged content are not covered by legacy zero data retention (Legacy ZDR) on the Claude API. They come under retention that applies regardless of the arrangement an organization has. Legacy ZDR itself carries a stated limit: Anthropic does not store customer prompts or responses at rest after the API response is returned, except where needed to comply with law or combat misuse.